An attestation in the Compliance API's Security posture response may have no matching stored activity, yet later daily checks still need something to compare it with. A record made from the response entry fills the gap, marked as having no activity. For the check's decision table it counts as an `attested` activity dated `attested_at`, whose value is whichever pairs with its `status`, if any: `completed` for `attested_completed`, for example. Each run showing the attestation refreshes the record's `status` and `state`, and an arriving Activity Feed activity whose `created_at` equals `attested_at` takes its place. This record is the row 10 placeholder.